**To a new teammate, on storing Claude conversations**

Welcome. You are inheriting the layer that saves our Claude API conversations. Our model is Claude Sonnet 5.6, which has preserved thinking: its `thinking` blocks stay valid only while the content before them is unchanged, and a request that fails this prefix check can come back as a 400 error.

Your main job is fidelity. Save what we sent and what we received, and replay precisely that. Resuming involves nothing special; it is simply the next request, with `system`, `tools` and the earlier `messages` holding the values they held before.

Be suspicious of helpful serializers. One that discards unfamiliar block types, or that reorders, merges or splits the blocks of an assistant turn, changes what preceded every later block. Persist the full `content` array in its original order.

You will see rows like this and want to clean them up:

```json
{ "type": "thinking", "thinking": "", "signature": "..." }
```

Leave them. The encrypted reasoning lives in `signature`. Skipping every such block takes that reasoning away from Claude, and skipping only a few opens a gap that invalidates the thinking after it. The same loss can happen earlier, during streaming: a home-grown parser may never emit a thinking block that got no text. The SDK's stream helpers preserve it.

Product will ask for two features that sound alike. A fork keeps the stored history as it is, and the branch's instruction goes in its first new user message or in a system message placed after that one. A "continue this somewhere else" feature, where the new conversation has a different history, cannot carry thinking along. Seed that conversation with a summary.